**Translating an owner's request into API fields**

When an organization owner asks a developer to script a change to "How Claude participates," the field to write is `reply_mode`. The owner sees that label on a channel's page in claude.ai, under Organization settings > Claude Tag. "How should Claude work in channels with guests" corresponds to `guest_policy`, "Enable Claude Tag in this channel" to `enabled`, and "Channel instructions" to `instructions`. "Model" is `model`, and "Environment" is `environment_id`. All six fields belong to the Claude Tag API, a beta open only to Claude Enterprise organizations.